**If a Managed Agents session sits paused at its spending cap all weekend, will my endpoint keep getting reminders?**

No. The webhook `session.budget_reached` fires when a Claude Managed Agents session reaches its budget and pauses, and it fires at most once for each budget value. A session with a budget amount of "500" (amounts are in cents, so $5) produces at most one such event for that value, however long the session stays paused. Changing the budget to a different amount gives it a new value, which has its own limit of one event.

Any reminders have to come from your own code. Delivery retries can still bring the same event to your endpoint more than once, so dedupe on the top-level `id`, which stays unchanged across attempts.